**Q: My Claude Sonnet 5.5 responses don't include any thinking content, so only the visible reply uses up `max_tokens`, right?**

No. On Claude Sonnet 5.5, thinking (the reasoning the model does before answering) counts against `max_tokens` even when its content isn't returned to you. Size the limit to cover the thinking plus the reply.

For agentic coding the advice is specific: set the limit to 128,000, which is the maximum for Claude Sonnet 5.5, and stream the response. In the Python SDK the argument is:

```python
max_tokens=128000
```

The field's spelling depends on the SDK language. Java and PHP call it `maxTokens`, while C# and Go call it `MaxTokens`.